**Q: What use cases did Anthropic list for Claude tool use at launch?**

Five appeared in the May 30, 2024 announcement, which made tool use (Claude's ability to interact with external tools and APIs) generally available for the Claude 3 model family. The first was extracting structured data from unstructured text. The second was converting natural language requests into structured API calls. Third came answering questions by searching databases or using web APIs, and fourth was automating simple tasks through software APIs. The last was orchestrating multiple fast Claude subagents for granular tasks.